**Q: For a voice agent where callers care about hearing something fast, which setup won in Anthropic's latency tests?**

In the Claude Cookbook "Latency Optimization on the Claude API" (published November 2, 2026), the phone line pick was Opus 5.5 at low effort with fast mode. Settings were ranked by p90 time to first token (TTFT, how long it takes to see any response from the model), and only those meeting a 95% quality bar qualified. The winner had a p90 TTFT of 0.65 seconds, 98.8% accuracy and a cost of $0.069 per task. Those figures came from a synthetic workload whose tools answer instantly, so expect different numbers on your own agent.